`discord-channel-thread-replies` belongs to Discord Messages Skills by Automations.app, a Claude marketplace plugin of writing skills for Discord. The skill drafts concise, in-context Discord replies, thread starters, Q&A prompts and topic redirects. While doing so, it preserves context and avoids unwanted pings. It is an instruction-only skill, and the plugin does not send the drafts.